**Q: Isn't it smarter to request every OAuth scope up front for my Zoom App, so I won't have to come back and add more later?**

No. Zoom Apps should follow the principle of least privilege, which the Zoom Apps security guide in the partner-built Zoom plugin (`anthropics/knowledge-work-plugins`) states as: "Only request the OAuth scopes and SDK capabilities you actually need." The rule covers two kinds of access. One is the OAuth scopes for the access tokens that authorize server-side REST API calls, a layer that the guide rates as medium risk because of its broader data access. The other is the SDK capabilities that your app requests through `config()`.